**My `.claude/skills` folder is gitignored, so a fresh worktree won't contain it. Will Claude Code still see my project skills there, or should I copy them over?**

On Claude Code v2.1.277 or later, no copying is needed. When a worktree checkout has no `.claude/skills` directory at its root, as happens when that folder is gitignored, Claude Code loads the main checkout's project skills in the worktree session.

If the worktree does have its own `.claude/skills` directory, only that copy loads, so a partial copy would leave out the rest of the main checkout's skills.

This read-through to the main checkout also covers `.claude/agents` and `.claude/commands`. The v2.1.277 requirement applies to skills. It behaves the same in worktrees created with `--worktree` or `git worktree add`.